A developer at a property management firm has an agent that compares contractor bids. He has been adding lines like "think very carefully" to its prompt and would prefer a real setting for how much work goes into each answer.

Claude Managed Agents (beta header `managed-agents-2026-04-01`) has one: `effort`, which sets how hard Claude works on each inference call. It belongs inside the agent's `model` object and takes `low`, `medium`, `high`, `xhigh` or `max`, written as a bare string or as an object. These two Python values for the `model` argument show both forms:

```python
model={"id": "claude-sonnet-5-5", "effort": "high"}
model={"id": "claude-sonnet-5-5", "effort": {"type": "high"}}
```

Models differ in which levels they accept, and an invalid pairing of model and level is rejected when the agent is created. The Python SDK needs `anthropic>=0.118.0` for `model.effort`.